During a design review, an engineering manager named Adaeze asks her team a question about their new refactoring assistant: who chooses the next step, and what makes the thing stop? One developer had been drafting his own cycle of sending a prompt, running a command and checking whether the work was finished.

In the Claude Agent SDK, that cycle comes built in and is called the agent loop. The agent loop is how Claude plans, calls tools, and decides when a task is done; tools are actions such as reading files, running commands or editing code. The Agent SDK, programmable in Python and TypeScript, supplies the same loop that powers Claude Code. With the Client SDK, which calls the Claude API directly, a developer writes the tool loop or lets the beta tool runner drive it. The Agent loop page in the Claude Code docs covers the deeper detail.